Catching slow drift as well as sudden spikes usually takes a mean and standard deviation computed over a rolling window, combined with rules such as Western Electric. No model takes part in this step: a deterministic script, kept under version control and unit tested, does the watching. Its author, the service owner or platform engineer, aims it at a single metric whose rolling baseline is stable, for example PR cycle time, post-deploy 5xx rate or CI test failure rate. That is how detection works in "closing the loop", a Stage 6 play in Anthropic's AI-native SDLC playbook.